Antitrust speeches, statements of interest and press releases from the DOJ come through several Atom/RSS feeds, organized by content type on the Antitrust Division's page at `https://www.justice.gov/atr/news-feeds`. Department-wide coverage works differently: one feed mixes releases from every division, including Civil, Antitrust and Civil Rights, so topic filtering is left to the client. The Regulatory Source Catalog in Anthropic's regulatory-legal plugin, checked as of May 2026 for the reg-feed-watcher skill, calls that feed DOJ Main and gives its URL as `https://www.justice.gov/news/rss`.